**If my API key or my saved login has a stray character in it, will Claude Code show one of those "invalid header" messages?**

Those two credentials surface under other names. Before sending to the Claude API directly or through an LLM gateway, Claude Code checks header values for characters HTTP can't carry, such as a line break. When the bad value is `ANTHROPIC_API_KEY`, you see `Invalid API key`, followed by the same kind of trailing description:

```text
Invalid X-Api-Key header value from ANTHROPIC_API_KEY: it contains a line break at character 41 (120 characters on 2 lines).
```

When the bad value is a credential saved by `/login`, Claude Code reports `Not logged in` instead. In that case, run `/login` again to save a fresh credential.